**Turning screenshot pruning off, or observing cache-hostile pruning**

A developer running Anthropic's computer-use-best-practices quickstart may want to retain all screenshots, or may want to see how keeping just the last N images hurts prompt caching. Each goal has its own setting alongside the default `"interval"` strategy.

```python
cfg.image_prune_strategy = "none"     # no pruning at all
cfg.image_prune_strategy = "simple"   # keep the last N, cache-hostile
```

The second option lets the cache-hostile behaviour be compared against the default. Both `"none"` and `"simple"` are values of the config field `image_prune_strategy`.